Per-message effort extends the effort setting on Claude Platform to conversations that are already under way. Effort itself controls how many tokens Claude spends on a response, which trades thoroughness for token efficiency. Per-message effort changes that level for later turns by means of a per-message `output_config`. The prompt cache, which holds a reusable prompt prefix from a recent request, is kept when the level is changed this way.